`error.details.error_code` is the field in the response body that carries the error codes specific to the Claude API's Delete RBAC Group endpoint. Its listed values are `rbac_group_grants_owner_access` and `rbac_group_owner_access_unconfirmed`, both with HTTP status 400, and `sandbox_egress_restricted` with HTTP status 403. Like any other method, this beta endpoint for Claude Enterprise organizations can also return the general HTTP errors.